A company whose staff use more than one email domain can let all of them find its Claude Team or Enterprise organization at sign-up, provided the extra domains are neither personal email domains (Gmail, for example) nor .edu domains, which can't be added. Each additional domain takes three steps from an admin on the Organization and access page: add it with "+ Add domain" under Domains, verify it, and switch on Discoverable. The owner's own domain is listed without being added. These are the allowed domains for organization discovery.